If no `pager` is connected, the example in Anthropic's On-Call Kit says that the paging routine is skipped and page-severity incidents fall back to @-mentioning the escalation contact, per `ONCALL.md`. The case illustrates a general practice: every capability left without a tool connection gets written down with what degrades in its absence. The place for that list is Gaps, a part of the `STACK.md` template in the anthropics/oncall-kit repository.